Early-morning Claude Code sessions at a Tokyo language-learning app keep landing on the previous day's row of the team spreadsheet. The export script builds its date from the laptop's local clock.

The Claude Code Analytics API uses UTC for every date. Its required `starting_at` parameter is written as YYYY-MM-DD and stands for UTC midnight of that day, and the response covers that one day. Tokyo is ahead of UTC, so work done at 8 a.m. local time belongs to the prior UTC date. A request with `starting_at=2025-09-08` yields records dated `2025-09-08T00:00:00Z`.

In Python, the script should derive the date in UTC:

```python
from datetime import datetime, timedelta, timezone

day = datetime.now(timezone.utc).date() - timedelta(days=1)
starting_at = day.isoformat()
```

Marking the spreadsheet column "UTC day" explains the offset to readers.